**Q: New to this, so apologies if it's basic. When Anthropic retains my Claude data, can its employees just read through it?**

No, human review is a very narrow exception. Retained data is processed by automated safety systems, which look only for potential harm. A human reviewer can reach content only after the automated system has flagged it.

When something is flagged for potential serious harm, the review is carried out by a small, designated group of safeguards personnel who are under contractual confidentiality. Their access is scoped on a need-to-know basis, and regulated data categories require approval from two people. Content that the automated system never flags stays out of a human reviewer's reach.